**Redirects must pass the same domain checks**

A redirect cannot carry a managed agent's fetch to an excluded site. In Claude Managed Agents, which uses the `managed-agents-2026-04-01` beta header, both the requested URL and any redirect destination have to be acceptable to the agent's `allowed_domains` or `blocked_domains` list and to the allowed or blocked domains that the organization has set for web fetch. Exclusion by either side is enough for the `web_fetch` call to give the agent an error result. The organization's list is configured in the Claude Console, on the Capabilities page.